**Stopping a sandbox on GKE (self-hosted Claude Managed Agents)**

The GKE procedure deletes only the sandbox's pod, because the `/workspace` volume goes with the `sandbox` object. Pause the session's own agent first, then run these commands with your session's ID:

```bash
SANDBOX=$(kubectl -n cma get sandboxes \
  -l anthropic.com/session-id=sesn_local_011CZkZAtmR3yMPDzynEDxu7 \
  -o jsonpath='{.items[*].metadata.name}')
POD=$(kubectl -n cma get sandbox "${SANDBOX:?}" \
  -o jsonpath='{.metadata.annotations.agents\.x-k8s\.io/pod-name}')
kubectl -n cma delete pod "${POD:-${SANDBOX:?}}" --grace-period=1
```

The first command gets the sandbox's name. The second finds the pod's name where it differs from the sandbox's, and the third deletes the pod.